**`not_found_error` and `request_too_large`: URL versus size**

`not_found_error` (404) means the Claude API couldn't find the requested resource, so examine the request URL, both the endpoint path and any resource IDs. `request_too_large` (413) means the request holds more bytes than the endpoint allows, and the maximum is set per endpoint. A 404 body looks like this:

```json
{
  "type": "error",
  "error": {
    "type": "not_found_error",
    "message": "The requested resource could not be found."
  },
  "request_id": "req_011CSHoEeqs5C35K2UUqR7Fy"
}
```